**A colleague suggested pinging Claude during idle time so the short cache doesn't lapse. Does that beat just buying the longer cache?**

On Claude Sonnet 5.5 with occasional pauses, it did. These pings are called keep-alive requests: extra Claude API calls that refresh the 5-minute prompt cache while the conversation waits. Anthropic sent them with `max_tokens` set to 1 in a 20-issue triage job where pauses lasted 6 to 32 minutes. With 5% of turns paused, keep-alive sessions cost 16% less on average than the 1-hour cache setting (13% to 20% less across three runs). With 10% paused, the saving was 8% (3% to 10%). The result depends on the model: on Claude Sonnet 5 and Claude Opus 5, the setting to use is the 1-hour duration.